**Capabilities settings: turning off or restricting web tools**

Capabilities is the Claude Console page where an administrator can turn off web search or web fetch for the organization, or restrict their domains. Those choices carry into Claude Managed Agents (beta) sessions. When a tool is off, each call to it returns an error result to the agent and the session continues. When domain restrictions exist, a search result or fetched URL has to pass two tests: the organization's restrictions and the tool's own domain lists.